A co-investigator must explain, in protocol language, what her team could do if a court or legislative committee demanded participants' identities. The example text in the FDA protocol template of Anthropic's clinical-trial-protocol skill, in the anthropics/healthcare repository, has a paragraph headed "Certificate of Confidentiality (if applicable)."

It says the certificate, issued by the National Institutes of Health (NIH), protects identifiable research information from forced disclosure. The investigator and others who have access to research records may refuse to disclose identifying information on research participation "in any civil, criminal, administrative, legislative, or other proceeding, whether at the federal, state, or local level." The paragraph also gives the rationale: by protecting researchers and institutions from compelled disclosure, certificates help achieve the research objectives and promote participation in studies, because they help assure participants of confidentiality and privacy.